**Coming from systems where org policy overrides everything: does an organization-level Claude Tag Bundle get evaluated first?**

No, it's evaluated last. In an environment that Anthropic hosts, Agent Proxy, which applies domain entries (allow and block rules) to requests, checks four levels in order:

1. Bundles attached to the Slack channel, including those attached by a claude.ai rule that applies a Bundle in many channels.
2. Bundles attached to that channel's workspace.
3. Bundles attached to your Slack defaults, which cover every workspace.
4. Bundles attached more widely, such as to your organization.

It stops at the first level holding a domain entry or Bundle credential that matches the request. A few exceptions exist, such as read-only entries with a priority that the API doesn't show. The Claude Tag API is in beta and limited to Claude Enterprise organizations.